A design studio invites freelance illustrators into some project channels as Slack guests, and the studio manager has been asking staff to stop calling on Claude whenever one joins. Claude Tag's `guest_policy` setting handles this, deciding what Claude does in a channel while a Slack guest is in it. With `{"type": "allow"}` Claude answers, with `{"type": "restrict"}` it does not, and with `{"type": "channel_only"}` it answers using only the Bundles attached to that channel itself. To keep Claude quiet while a freelancer is present, the manager includes the policy in the beta Claude API request `POST /v1/organizations/claude_tag/slack_channels`:

```json
{
  "slack": {"channel_id": "C0456EFGH", "workspace_id": "T0123ABCD"},
  "settings": {"guest_policy": {"type": "restrict"}}
}
```

A null value clears the channel's policy.